**Q: If I ask Claude about a contract with CiteLLM added, I get the actual passage behind the answer and not only a page number, right?**

Right. According to CiteLLM's listing in the Claude marketplace, every answer about a PDF comes with a precise citation made up of both the page and the passage it came from, and that passage is highlighted in an interactive viewer. A clause in a contract is one of the examples CiteLLM gives for its connector. The others are figures from a 10-K filing and the key points of a report. In each case you ask Claude about the PDF, and CiteLLM says the answer arrives tied to its place in the document.